**Briefing: a Code with Claude London session on a murder mystery game business**

The Code with Claude London listings on claude.com include a session whose URL title reads "From idea to income: how I built an AI-powered murder mystery game business with Claude." The title is written in the first person, from the point of view of the person who built the business. Its short description names three subjects, which run from the story to the physical product to tax.

**The story.** The description opens with the phrase "Zero to shipped" and applies it to the work of getting Claude to produce coherent multi-character narratives with interlocking clues. A multi-character narrative is a story that involves several characters, and interlocking clues are clues that fit together with one another. The stated standard for these narratives is coherence.

**The product.** The second subject is a generation pipeline for print-ready PDF kits. A pipeline here means a sequence of steps that produces an output, and "print-ready" means that the PDF files are in a state to be printed.

**The tax work.** The third subject is cross-border VAT compliance, which the description says was automated with a Claude Code agent. VAT is value-added tax, and "cross-border" indicates that more than one country is involved.

All three points are claims made in the session's description. Claude is named for the narrative work, and a Claude Code agent is named for the VAT automation.